`computer_toolset_20260801` and `computer_20251124` are two request shapes for computer use, the Claude API's desktop control tool. The first is the current, GA computer toolset; the second is the earlier tool behind beta `computer-use-2025-11-24`. They are mutually exclusive within a request, so a request's `tools` array can declare one form or the other but not both.